A 529 error on a fallback credit retry, when it says that redemption is temporarily unavailable, leaves the refusal's credit token intact. Fallback credit is the Claude Platform beta (header `fallback-credit-2026-07-01`) that bills a retry on another model at cache read prices when the token is sent. The SDK retries this 529 itself, so application code has no reason to switch to a simpler request or drop the token. Stepping down to simpler retries is reserved for 400 errors, which the Python SDK raises as `anthropic.BadRequestError`.